Lucía, an operations coordinator at an events agency, used to hand Claude a long task in Cowork and let it proceed with no approval prompts. This morning she can't, and she asks the workspace administrator what happened.

What she used is Cowork's "Act without asking" mode, which lets members have Claude act without asking for approval. It can be enabled or disabled for the whole organization, and once it is disabled, members can no longer let Claude work that way. The administrator can confirm a change in the Claude API's compliance activities feed, which logs it as `org_cowork_act_without_asking_mode_enabled` or `org_cowork_act_without_asking_mode_disabled`:

```
GET /v1/compliance/activities?activity_types[]=org_cowork_act_without_asking_mode_disabled
```

A recent record of the disabled type would explain Lucía's morning, and its `actor` field shows who made the change.